Locating the precise point where a cached Claude API prefix diverged is a job for a payload diff or, where the platform has it, cache diagnostics. Token counts cannot do it. A read is possible only where some previous request wrote a cache breakpoint, so a broken prefix makes the read count fall, frequently to zero, rather than marking the changed byte. The `usage` fields thus detect the break but leave its position unknown.